# A pairing session: an egress edit on a renamed tunnel install

Priya and Tom manage a Claude Enterprise MCP tunnel on Kubernetes with `kubectl apply`. Their install name is `tools-tunnel` rather than the default `mcp-tunnel`.

**Tom:** I changed the egress policy in `values.yaml`. If it's wrong, the rollout will stall and we can back out.

**Priya:** Not with that setting. Egress rules, like any `networkPolicy` value, reach the running pods the moment they're applied. A bad rule drops their connections before a rollout check happens. We review it now.

**Tom:** Reviewed. The standard commands all say `mcp-tunnel`, though.

**Priya:** Our install name replaces it in every step and command. Render from the directory that holds `values.yaml`, using the chart version and digest we verified:

```bash
helm template tools-tunnel \
  oci://us-docker.pkg.dev/anthropic-public-registry/charts/tunnel:<chart-version>@<chart-digest> \
  -n tools-tunnel \
  -f values.yaml > rendered.yaml
kubectl apply -f rendered.yaml
```

**Tom:** Could Kustomize deploy the rendered output instead?

**Priya:** Yes. Either way we watch the rollout next, then list the gateway pods:

```bash
kubectl -n tools-tunnel rollout status deployment/tools-tunnel
kubectl -n tools-tunnel get pods -l app.kubernetes.io/component=gateway
```

Helm and Argo CD installs finish with the same pair.

**Tom:** And when a procedure has no `kubectl apply` variant?

**Priya:** Then we use the Helm instructions. That fallback covers `kubectl apply`, Kustomize and Argo CD. Helm commands work from `values.yaml` unless a step states something else.